Three colleagues at a publishing house each want a dedicated workspace in Claude Cowork, but their materials are in different places. Ines has nothing yet for a new book series. Marcus works out of a manuscripts folder on his laptop. Dana has already built up a project in her conversations with Claude.

A Cowork project can be created in three ways, depending on where the materials already live. Ines starts **from scratch**: the project begins empty, and she adds instructions and context as she goes. Marcus starts **from an existing folder on his computer**, and that folder becomes the project's working directory. Dana starts **from an existing project**, so its instructions and knowledge carry over. All three click **Projects** in the sidebar, then **New project**, and choose the option that makes their setup easiest.